`/my-voice`, the custom writing-style skill built in Claude Cowork, starts as a snapshot, while a person's voice keeps moving. After editing a draft that Claude wrote, the person should feed the correction back. They can tell Claude to add the rule to `/my-voice`, or say "remember that" in the moment, and Claude writes it into the skill's memory. Over a few weeks the profile tightens until drafts barely need editing.